# Commit Message, Explained: "Set thinking and effort explicitly"

A Java batch summarizer picks its Claude model from a configuration value. This commit changed how it builds Claude API requests.

```text
Set thinking and effort explicitly

modelId may be Opus 4.8, Opus 5 or Opus 5.6. With neither
setting present, the three behave differently.
```

```java
MessageCreateParams params = MessageCreateParams.builder()
    .model(modelId)
    .maxTokens(16000L)
    .thinking(ThinkingConfigAdaptive.builder().build())
    .outputConfig(OutputConfig.builder().effort(OutputConfig.Effort.HIGH).build())
    .addUserMessage(report)
    .build();
```

**What "behave differently" covers.** Thinking is Claude's reasoning before the answer. Without a `.thinking(...)` call, Claude Opus 4.8 does none, and neither does Opus 4.7. Claude Opus 5 has thinking on by default and runs it adaptively. Claude Opus 5.6 always thinks, as do Opus 5.5 and Sonnet 5.6.

**Why the thinking line stays.** For Opus 5.6 the line is optional, since `ThinkingConfigAdaptive` equals omission on that model. For Opus 4.8 it is what turns thinking on.

**Why the effort line was added.** Unset effort resolves to `high` on Opus 5 but to `medium` on Opus 5.5, Opus 5.6 and Sonnet 5.6. The team wants high effort on every route, so the constant is written out. On those three models effort is also the way to control thinking depth, because a thinking budget and `ThinkingConfigDisabled` each return a 400.

**What the pair provides.** Adaptive thinking combined with effort on one builder gives cost-quality control: the thinking mode stays fixed, and the effort constant is the value to adjust.